Midway through paging a very long transcript, a publisher's backup job gets a 429 saying that too many large transcripts are being read at once. Its workaround is to skip ahead or restart from the beginning, which leaves gaps or repeats work.

Anthropic's Compliance API marks this response with `error.details.error_code` set to `transcript_read_server_busy`. It comes from `GET /v1/compliance/apps/sessions/local/{session_id}/messages`, and the job should handle it as follows:

1. Wait the number of seconds in `retry-after`. If the header is absent, use exponential backoff, starting at 1 second and doubling up to 60 seconds.
2. Send the same request unchanged, with the same `page` value, or with none if the original had none.
3. If the error returns, wait and retry in the same way.

If the error keeps recurring across runs, the developer should contact their Anthropic representative and include the `request-id` response header.